When a Claude Enterprise MCP tunnel's page lacks both a banner and a **Connect tokens** section, the next move is a request for access. Contact the Anthropic account team, ask for access to MCP tunnels, and then return to the page under **Organization settings > Tunnels** in claude.ai for another look. Those two absences mean the tunnel belongs to the research preview and the organization doesn't yet have access.